An agent written in Go that makes many tool calls builds up old tool results in its conversation. The Claude API's beta context editing can clear them. With the Anthropic Go SDK, the request is made through `client.Beta.Messages.New` under the beta constant `anthropic.AnthropicBetaContextManagement2025_06_27`. The edit placed in `ContextManagement.Edits` is a pointer to `anthropic.BetaClearToolUses20250919EditParam`, stored in the union member named `OfClearToolUses20250919`.

```go
Edits: []anthropic.BetaContextManagementConfigEditUnionParam{
    {OfClearToolUses20250919: &anthropic.BetaClearToolUses20250919EditParam{ /* ... */ }},
},
```